**Sending a message to Claude and printing the result in C#**

Getting a reply from Claude onto the console takes two steps once a request is ready in the Anthropic SDK for C#: await the call, then hand the returned value to `Console.WriteLine`. The request is a `MessageCreateParams` object, and the awaited call is the `Messages.Create` method of an `AnthropicClient`.

```csharp
using System;
using Anthropic;
using Anthropic.Models.Messages;

AnthropicClient client = new();

MessageCreateParams parameters = new()
{
    MaxTokens = 1024,
    Messages = [new UserMessageParam("Hello, Claude")],
    Model = Model.ClaudeOpus5_6,
};

var message = await client.Messages.Create(parameters);

Console.WriteLine(message);
```